**Turning on debug logging for the Claude Code self-hosted runner**

*Most runner flags have an env var. What's the one for log level, and can I set it to `warn`?*

Log level is one of the exceptions: it has no environment variable, so you set it with the `--log-level <level>` flag. It accepts two values, `info` and `debug`, and `warn` isn't among them. Without the flag the runner logs at `info`.

```bash
claude self-hosted-runner \
  --environment-secret-file /etc/claude/secret \
  --log-level debug
```

For the authoritative flag list on your installed version, run `claude self-hosted-runner --help`. The self-hosted runner is the process that executes Claude Code cloud sessions on your own hosts, and self-hosted environments are in public beta on Team and Enterprise plans.